An IT administrator at an architecture firm has been opening each role one by one to see which of them can use a particular connector in Claude. The firm runs a Claude Enterprise organization, so one API call can replace that routine. The List Connector RBAC Roles endpoint, part of the beta Connectors API, takes a single Connector and reports what each of the organization's RBAC (role-based access control) Roles grants for it:

```
GET /v1/organizations/connectors/{connector_id}/rbac_roles
```

The `connector_id` in the path is the Connector's ID, which starts with `mcpsrv_`. The request must carry the header `anthropic-beta: ce-connectors-2026-09-16`, or it returns `404`. The API serves Claude Enterprise organizations only. Claude Platform (Claude Console) organizations and organizations with HIPAA readiness enabled cannot use it.